Take a request made of 70,000 tokens read from the prompt cache, 20,000 tokens written to the cache and 15,000 uncached input tokens. All three count toward prompt length, which comes to 105,000 tokens. That total is over 100,000, so on a model priced by prompt length the request pays the higher prices. The model with this pricing on Claude Platform is Claude Haiku 5.5, which measures a prompt by all of its input tokens, cache reads and cache writes included.